**Q: How do I tell whether the backup model ran, and whether it was the one that answered?**

Check two things in the Claude Messages API response when using server-side fallback (beta, `server-side-fallback-2026-07-01`), which retries refused requests on another model.

First, scan `usage.iterations` for an entry whose `type` is `fallback_message`. Its presence shows that a fallback model ran. Running isn't the same as answering, because that model can decline too.

Second, read `stop_reason`. If a `fallback_message` entry exists and `stop_reason` is anything other than `refusal`, such as `end_turn`, the fallback model answered. In that case the top-level `model` field holds its ID, which you read as `response.model` in the Python SDK.